**Terminal walkthrough: from listing a Managed Agents session to retiring it**

Inspection and operations calls on Claude Managed Agents sessions are typically made from a terminal with the `ant` CLI, not from application code. This walkthrough follows one experiment session to its end.

Start by finding it. The list is paginated, and this form prints four fields per session as JSON lines:

```sh
ant beta:sessions list --transform '{id,title,status,created_at}' --format jsonl
```

Put the ID you want in `SID`. If the agent is still working, follow its events live:

```sh
ant beta:sessions:events stream --session-id "$SID" --format yaml
```

Next, fetch the single session to see what it has consumed:

```sh
ant beta:sessions retrieve --session-id "$SID"
```

Look at `usage.list_cost`. It is cumulative, priced at public list rates, and shaped as `{amount, currency}`. Read `amount` as cents in an integer string: "500" is $5, and "1275" is $12.75.

Two commands can retire the session, and neither can be undone.

```sh
ant beta:sessions archive --session-id "$SID"
```

Archiving leaves the session read-only for good. The session object has a nullable ISO 8601 field, `archived_at`, for the archive timestamp. Pick this command when the work is finished and someone may still want to read the session.

```sh
ant beta:sessions delete --session-id "$SID"
```

Deleting goes further. It permanently removes the session together with its event history, its container (the isolated compute instance where the agent's tools ran) and its checkpoints. Note the cost figure and anything you need from the events before you run it.